**Budgets as a control on Managed Agents spend**

Budgets in Claude Managed Agents (beta) come in two forms. The session budget caps one session's spend, measured at public list prices. The deployment budget applies that same cap to each session the deployment starts. Reaching the cap pauses the session along with every thread in it. The cap is not a hard ceiling, because requests already in progress can complete and the tool calls from them still run, which can take spend above the figure you set.